A footnote showing a quotation and the document it came from can be built the same way for PDF (`page_location`) and plain text (`char_location`) citations in the Claude API. Either type identifies its document through `document_title` and `document_index`. The quotation is exact and adds nothing to output tokens; the field that delivers it is `cited_text`. This Python function treats the citation as a dictionary:

```python
def footnote(citation):
    return (
        citation["document_index"],
        citation["document_title"],
        citation["cited_text"],
    )
```